**Timeline: the two clocks on a Claude saved login**

A saved login in Claude, a beta feature rolling out gradually on Pro, Max, and Ultra plans in the US, is subject to two different time limits. One governs the stored password, and the other governs how long a browser stays signed in. This example follows a login set to "Always allow," the mode in which Claude can sign in without asking.

- **Day 0.** You save the login and Claude signs in through the cloud browser. The password will expire in 90 days, as it would under "Ask every time." The session is separate: the cloud browser can stay signed in for up to seven days after it was last used, unless the site ends the session or someone signs out. Claude Duet keeps that session across chats and tasks. The built-in browser in Claude for Mac can instead stay signed in for future sessions on that computer.
- **Day 60.** You change your password on the website, then select "Update password" in your saved logins. Only the saved copy changes, and the 90 days restart, moving expiry to day 150.
- **Day 150.** The password expires. It can no longer be used, and Anthropic deletes it from its database. The site and username don't expire automatically, so the entry stays in your list until you remove it.
- **After day 150.** The next time Claude tries to sign in to the site, you can enter the password again. You may need to turn "Always allow" back on.